On Monday a mobile engineer is asked to help with the caption writer in a photo-sharing app. She already belongs to the company's Claude Platform organization as an organization developer, yet she has no access to the caption project, and she suspects a browser problem.

Her browser is fine. The project lives in a workspace created for it, and organization users and organization developers enter such a workspace only when an admin adds them.

The admin opens the Members page in the Claude Console (`platform.claude.com/settings/members`) and clicks **Add to workspace**. Three choices follow: the workspace, the organization member, and the workspace role that the member will hold there. Workspace Developer suits this engineer, because it allows creating and managing API keys and using the API, whereas Workspace User covers only the playground. A second click on **Add to workspace** confirms the addition.